Grace owns a design studio on a Claude Team plan and has two plugins to hand out. She wants everyone to keep the brand voice plugin permanently, while the meeting notes plugin should arrive ready to use but be easy to drop for people who dislike it.

An organization plugin marketplace, which Team and Enterprise owners can create, has a preference for each case. A plugin set to **Required** is automatically installed for all members, and they can't turn it off or remove it, so that suits the brand voice plugin. A plugin set to **Installed by default** is automatically added for everyone in the organization, but members can turn it off if they choose, which suits meeting notes. Both arrive without any action from members, and the difference is whether a member can opt out.